**Several edits in one request blur the diagnosis**

A client that makes several history edits between two Claude API requests may get no specific name back for the preserved thinking break. A single shortening that the API does not classify further has the same outcome. Treat it as truncation or compaction: the options include server-side compaction, context editing, and simple compaction, which replays a summary plus the new turn and nothing older. The kind still says what happened, `blocks_removed` or `blocks_replaced`, while the pattern reads `unknown`.